More reliable Bash tool calls were the reason Claude Code relocated its shell snapshots to `~/.claude` from `/tmp`. In the same release, the last 5 lines of a command's output became the basis for progress messages from the Bash tool, and Vim mode users received c, f/F and t/T. That release of Anthropic's terminal coding tool was version 1.0.48.